**Q:** I've been reading up on how Sourcegraph set up Cody back in the Claude 3 days. Apart from the default model, what else could people pick, and why would they?

**A:** Anthropic's case study on Sourcegraph names two alternatives to Claude 3 Sonnet, the free plan's default in the Cody AI coding assistant. Cody Pro and Enterprise users could take advantage of Claude 3 Opus, which the case study described as Anthropic's most powerful model, with industry-leading coding abilities and long-context recall accuracy. Developers also had the option of Claude 3 Haiku, described there as Anthropic's fastest model, for use cases where rapid responses were critical.